**Replacing, clearing, or keeping a Claude Tag Bundle's repository list**

Three outcomes are possible for each of a Bundle's two repository lists. To replace one, send its entries; their order, letter case, and duplicates are ignored. To empty one, send an empty list or `null`. To keep one as it is, omit its field. Sessions that are already running pick up the change, with some delay. These rules govern the JSON body of Update Bundle Repositories in the beta Claude Tag API, open to Claude Enterprise organizations only.

The following body empties the read-only list and keeps the write access list:

```json
{"read_only_repositories": []}
```